Grading assistant turns independently is one way to score a multi-turn conversation in an eval of a Claude-powered app, and it has a known blind spot. The grader judges each reply by itself, so a reply that builds on a mistake made in an earlier turn can still look fine and be marked "good" although the conversation as a whole is not. Because of this, the default is to grade the conversation's outcome. Per-turn grading is used only when the person who owns the eval explicitly wants it.